**Our Claude Approvals policy is still `mode: observe`, so it can't affect automatic Code Reviews yet. Right?**

It can. Observe mode means that the **Claude Approvals** check shows what your policy would decide without enforcing it, but it doesn't preserve automatic reviews from Code Review, the Claude Ship agent that reviews GitHub pull requests. Those reviews normally stop on a pull request whose changed files are each under a directory with a policy file, and that applies equally to enforced policies and to policies in observe mode.

They continue if a rule for those files names the `claude/code_review` classifier, so list it from the first trial version of the policy, for example as `advisory: [claude/code_review]`. Approvals is in public beta for Team and Enterprise plans.